**Q: Does the ux-copy skill in Anthropic's Design plugin say anything about tooltips, loading screens or onboarding?**

Yes, with one short rule for each. Tooltips should be concise and helpful, and "never obvious", meaning they shouldn't tell users something already plain to them. Loading states, the text shown while a user waits, should set expectations and reduce anxiety. Onboarding copy should use progressive disclosure, introducing one concept at a time.

These three sit among the skill's copy patterns, next to its guidance for calls to action, error messages, empty states and confirmation dialogs. The skill is defined in design/skills/ux-copy/SKILL.md in Anthropic's GitHub repository anthropics/knowledge-work-plugins.